Python and TypeScript developers building on the Claude API can have tool handling in a conversation automated by a tool runner, and can have tool inputs validated in a type-safe way. Both capabilities make tools simpler to create and execute. They arrived together in the two SDKs on September 17, 2025, as a beta named tool helpers.